An extraction loop with strict tools runs on a Claude message thread (beta server-stored conversation, header `message-threads-2026-08-12`), and one turn's output never fits the schema. The loop should act on that response immediately: skip adding it to the local history, then send a create request with the conversation minus that response. A later 404 is not the signal to wait for. The API might have left the response unstored, although the SDK thread helper can hold on to it. The failure shows up as an `error` event when streaming, or as `stop_reason: "schema_enforcement_failed"`.